If a final rule or notice of proposed rulemaking (NPRM) is compared with a policy that isn't the right target and every requirement comes back as no gap, a long report is not wanted. One short paragraph replaces the per-requirement analysis: the policy already covers the matter, these other policies are the ones the regulation actually touches (rerun `/regulatory-legal:policy-diff` against them), and here is when to review again. The reasoning, that such a result is a routing problem rather than a compliance analysis, comes from `policy-diff`, a regulatory-legal plugin skill in Anthropic's claude-for-legal repository.